"Add a host" is the procedure for putting one more host beside a Docker Compose install of a Claude Enterprise MCP tunnel that's already running. It copies the first host's files and replaces the full setup. A different path applies to another install of an existing tunnel: there the Owner opens that tunnel's page in claude.ai instead of creating a new tunnel, and names the new connect token for that install.